Routines in Anthropic's oncall-kit, a reference implementation on GitHub for running Claude in an incident channel, are standing instructions that are kept thin on purpose. A routine decides *when and where* work runs. *How* it runs is decided by the skills, which are markdown instruction files that each tell Claude how to do one job, and by `ONCALL.md`. The `routines.md` template warns against putting a threshold or a format into a routine: those count as policy and should go into the repo through a PR.